A fitness-coaching app's database has a required "reason" column for every action its agent takes, and the same value is printed in the member's chat. Inserts fail on approved actions, and members ask what "high_risk" means.

Both symptoms come from misreading `reason_code` in Claude Managed Agents (beta). Under the `auto` permission policy, where the server evaluates each tool call, the tool-use event's `evaluation` object includes a `reason_code` when the outcome is `ask` or `deny`. An allowed call has none:

```json
{"type": "auto", "evaluated_permission": {"type": "allow"}}
```

The column therefore needs to accept an empty value. As for the chat, `reason_code` is a value for the client to branch on and to keep in audit records; it is not text for end users. The app can store `"high_risk"` or `"indeterminate"` as received, show members its own sentence for each case, and tolerate codes it does not recognize.